A research operations lead runs an overnight agent that should leave a finished slide deck for the morning meeting. Nobody is at a desk, and no copy of PowerPoint is open on the machine, so there is no live document to edit. The market-researcher agent plugin in Anthropic's financial-services GitHub repository covers this case with the pptx-author skill, found at `plugins/agent-plugins/market-researcher/skills/pptx-author/SKILL.md`. The skill produces a .pptx file on disk instead of driving a live PowerPoint document. It is meant for headless runs, meaning managed-agent (CMA mode) sessions with no open Office app, where the deck has to be delivered as a file artifact rather than edited through the `mcp__office__powerpoint_*` tools.